**Q: I'm new to managing Anthropic with Terraform. Is there a way to see where the data kept by Anthropic's safeguards systems ends up for each of our Workspaces?**

Yes. The Anthropic Terraform provider's `anthropic_beta_workspaces` data source has a read-only attribute for this: `items.inference_data_privacy.safeguards_storage`. It shows where the data that Anthropic's safeguards systems retain for the Workspace goes, and it does so through three nested attributes named `external`, `internal` and `none`. A recent change may not have taken effect yet, so keep that in mind when you read the value soon after a change. To have Terraform read `inference_data_privacy` at all, put `efs-2026-10-01` in `betas`. The `safeguards_storage` attribute is then included even if your organization doesn't have External Storage enabled.